**Letter to a new teammate taking over latency testing for our Claude API app**

Welcome. Here is how we time changes, so that your numbers can be trusted alongside ours.

Whenever you compare the setup we run today with a modified one, four things must be true. Both versions run interleaved within the same run. Both work through the same tasks. The client you time from sees what production sees. The prompt cache is warm. The reason for the shared run is that Claude API latency varies with traffic load and time of day, so last week's number is no baseline for today's test.

You also need to know how much the timings wobble on their own. Run the current setup twice on our eval (the task set that scores answer quality) and note the gap between those two runs. That gap is your noise. If your change moves the result by less than that, write "can't tell". Please don't write "no change", because that says something the runs haven't shown.

You will often arrive with several ideas. Test each one by itself against the current setup first. Afterwards, combine only those that helped and test the combination, since latency effects don't simply add up.

When you hand work over, give us one diff per change, so we can tell each change's effect apart from the others. Tag each diff with one of three labels: *measured* if it was timed and also checked on the eval, *quality not checked* if it was timed at most, or *proposed*. Leave the diffs uncommitted until the person who asked for the work says to commit.